Cleanup code that removes end customers' records from Claude Platform should count one sequence as success: a server error, then a second attempt, then a `404`. Deleted user profile IDs get a `404` from the user profile endpoints, so this status on the second attempt shows that the original request did its work despite the error. Sending the request again after a server error is the recommended handling for `DELETE /v1/user_profiles/{id}`.